**I work in finance and came across the S&P Global plugin in the Claude Marketplace. Is it meant for people like me, or is it more of a general-interest tool?**

It is aimed at people in your line of work. According to its Claude Marketplace listing, the S&P Global plugin is built for financial professionals who need institutional-grade research and analysis, "grounded in the data that moves markets." The skills it ships with fit that audience: company tear sheets, industry transaction summaries and earnings call previews. The example prompts on the listing do too, such as a corporate development tear sheet on BNY Mellon or preparation for Salesforce's Q3 earnings, both sourced from S&P Capital IQ.